Turning a purchase order (PO) into invoices, using invoices to onboard suppliers, and seeing the current cash position across currencies are three finance tasks that one Claude marketplace plugin names as sample uses. Its description offers them as examples of orchestrating actions across an Airwallex account through plain-language requests to Claude. The plugin whose listing gives these three examples is Airwallex AgentOS.